**I'm cleaning out a lot of old stuff in Customer.io. I figure I can just set deletes to "always allow" in the Claude app so I don't have to click each time. That works?**

It doesn't. With the Customer.io connector in Claude's apps, every delete needs your approval, and that approval can't be set to always allow. You'll approve each deletion as it comes up. Deletes run through their own tool, `cio_delete_api`, which is kept apart from the tools for reads (`cio_read_api`) and writes (`cio_write_api`). The connector's listing in the Claude marketplace also says that before any delete, Claude names the account and workspace it will change and waits for your yes.